**Q: Why would my backup Claude model reject a request that the first model took without complaint? I didn't change anything between the two.**

The unchanged request is the reason. When the client-side fallback middleware (beta) retries a refused request on the next model in your list, it sends your original settings along, and the fallback model might not accept all of them. The result is a 400 error on the retry.

Read the error to see which field it names, then set that field on the fallback entry for that model. A different value replaces the original, and `null` removes the field from the retry. Fast mode is worth checking first, as `speed: "fast"` commonly triggers this error.